**Glossary: stop reasons that a structured outputs client meets**

Each Claude API response carries a `stop_reason` field that says why generation ended. With structured outputs, the feature that holds Claude's JSON output or a strict tool's input (`strict: true`) to a JSON schema, this field decides whether the content is safe to use.

**`end_turn`.** The only value under which JSON output should be parsed.

**`tool_use`.** The only value under which a strict tool's input should be parsed and the tool executed. Each of the two features has its own accepted value, and under every other stop reason the output might not match the schema.

**`max_tokens`.** The JSON was cut off. Send the request again with a larger token limit, sized at roughly twice the output you expect, thinking included. The setting is spelled `max_tokens`, except in the Java and PHP SDKs (`maxTokens`) and the C# and Go SDKs (`MaxTokens`).

**`refusal`.** Claude declined for safety reasons. The HTTP status is still 200 and the generated tokens appear on the bill. Because the refusal message outranks the schema's constraints, the text might not fit the schema.

**Endings that can keep a partial tool call.** When a response ends at a stop sequence (text you supply to end generation), a refusal or the context window limit, a strict tool call that was cut off can remain in the response, provided that it matches its schema. One of its values can be incomplete, so passing validation does not show that the call is whole. An agent that gates execution on `tool_use` skips such calls.